Claude in Slack, launched by Anthropic on October 1, 2025, can be used in three ways. The first is direct messages, where a user starts a private conversation with @Claude for one-on-one assistance with research, writing or analysis. The second is the AI assistant panel, opened from Slack's AI assistant header. The third is thread participation, where Claude joins a thread after being mentioned.